Who manages the Google Cloud offering determines whether an agent toolset can carry `allowed_domains` or `blocked_domains` for Claude's web tools. When Google manages it, support looks like Microsoft Foundry's: the Messages API alone, with Available status. When Anthropic manages it, Managed Agents is added in Beta, the same pairing found on the Claude API and Claude Platform on AWS. The offering with both APIs is named Claude Models on Google Cloud (Anthropic managed).